# Two ways to decode a button value in Zoom Team Chat bots

When a user clicks a button in a Zoom Team Chat chatbot message, the bot handles an `interactive_message_actions` event, and the button's `value` string tells it what to do. Two official samples, described in the Zoom plugin's Team Chat samples reference (Anthropic's knowledge-work-plugins repository), decode that string differently.

**zoom-erp-chatbot-sample destructures the value.** Its approval handler takes `payload.actionItem.value` and splits it into a decision and an expense ID in one line:

```javascript
const action = payload.actionItem.value;
const [decision, expenseId] = action.split('_');
```

It then calls `updateERPStatus(expenseId, decision)` followed by `sendConfirmation(payload.toJid, decision)`. Approvals and rejections share one code path, and the decision is passed along as data.

**task-manager-sample branches on a prefix.** It tests `actionItem.value.startsWith(...)` and runs a different database call for each operation:

| Prefix | Operation | Call |
|---|---|---|
| `view_task` | Read | `db.getTask(taskId)` |
| `complete_task` | Update | `db.updateTaskStatus(taskId, 'completed')` |
| `delete_task` | Delete | `db.deleteTask(taskId)` |

Each prefix already contains an underscore, so the ID is the third piece of the split:

```javascript
const taskId = actionItem.value.split('_')[2];
```

**Creation uses a different event.** The task manager does not create tasks in the button handler. That work happens under `bot_notification`, where the prefix test is applied to the command text `cmd`. If `cmd.startsWith('create task')` is true, the bot runs `parseTaskCommand(cmd)`, saves the result with `db.createTask(taskData)` and answers with `sendTaskCreatedMessage`.